**Failure handling Mode in Inference hooks**

**Mode**, under **Failure handling** in the settings for Claude Enterprise Inference hooks, determines what happens while the AI security server is unreachable or its verdicts time out. **Block the request** stops inference when no verdict can be delivered, which is failing closed. **Allow the request** lets the request proceed to the model without inspection, which is failing open. The dropdown menu has a third option, **Shadow mode**, which serves as a rollout tool rather than a failure policy.